Before changing how its login tokens are signed, the team behind a photo-printing service drafts a database column that records which signature type each customer first logged in with. They assume that long-standing customers will keep receiving the old type on renewal.

That column would give wrong answers. For signing in with Claude, a Beta Service, a refresh follows the app's current signing setting, whenever the person originally signed in. ID tokens use ES256 unless the app is switched to RS256 in the Claude Console. Once that switch takes effect, a refresh returns an ID token signed with RS256, including for customers who signed in earlier under ES256.

The verifier therefore needs one app-wide setting. It accepts only the algorithm that the app is set to, except during the switch itself.